Reporting a `violation` on a Safety Case means also telling Anthropic which categories you confirmed, at least one and at most four. A value such as `cyber` works, and `other` covers the case where no category fits. Sending `benign` or `undetermined` gets a 400 error. A `no_violation` finding needs no categories, so an empty list or a missing field are both accepted. The Safety Cases API (beta) takes these values in `policy_categories`.